Every placeholder in a team's practice profile should reflect a decision by the user to skip, not a question that scrolled past. To ensure this, setup of the commercial-legal plugin in anthropics/claude-for-legal includes this prompt ahead of writing that configuration file: "Before I write your practice profile, here's what's still open: [list]. Want to fill any of these now, or leave them as placeholders?" Claude is told to wait for the answer, and to list in particular skipped playbook positions, seed agreements and the "one thing" deal-breaker. Silent gaps are never allowed under the cold-start-interview skill.